**I ran the function Claude asked for. What format do I send the output back in?**

I'm new to tool use with the Claude API. My function returned a value, and now I'm not sure how to package it.

Put it in a tool result block. This is a content block with `"type": "tool_result"` and three properties: `tool_use_id`, which matches the ID of the tool use block that requested the call; `content`, which holds your function's output as a string; and `is_error`, which says whether execution failed. In Python it looks like this:

```python
{
    "type": "tool_result",
    "tool_use_id": response.content[1].id,
    "content": result,
    "is_error": False
}
```

Here `response.content[1]` is Claude's tool use block, and `result` is what your function returned.